# Reply to a help request: "Would a new key bring our local sessions back?"

**The request.** "Our Claude Compliance API job fetches transcripts of local sessions, the ones that run on users' machines. Tonight every call returned 404, even `GET /v1/compliance/apps/sessions/local`. I'm about to create a key with more scopes and clear the failed IDs. Is that right?"

**The reply.** Please hold off on both steps and open one of the response bodies first. The local session endpoints have two 404 messages, and both arrive with `error.type` set to `not_found_error`. Matching on status and type is the normal practice with this API, but it cannot separate these two. Only the text in `error.message` can:

- `Local session not found.` concerns the one session ID in the path.
- `Local sessions are not available.` concerns the endpoints themselves.

The list call takes no session ID and still failed, so I expect you will see the second message. It means that the local session endpoints, the list included, are currently unavailable to your parent organization. Which ID you send makes no difference, and nothing on the customer side changes it either: a fresh key, an added scope or a different setting leaves the response the same. The condition can be temporary.

If that is the message on all of your calls, do the following:

1. Leave the queued session IDs where they are. The response says nothing about whether those sessions exist.
2. Let the next scheduled run try them again.
3. Save the value of the `request-id` response header from a failing call.
4. Should the same message keep coming back, contact your Anthropic representative and pass along that `request-id`.